A carpentry-estimate startup has to provision, from its Go setup program, a hosted place for its Claude assistant to work. Network access should be restricted, yet the assistant must still install packages and use the startup's MCP servers.

In Claude Managed Agents this is a cloud environment with limited networking. The Anthropic Go SDK builds it through nested union types: `OfCloud` picks the cloud configuration, and `OfLimited` picks the limited network mode.

```go
environment, err := client.Beta.Environments.New(ctx, anthropic.BetaEnvironmentNewParams{
    Name: "my-dev-env",
    Config: anthropic.BetaEnvironmentNewParamsConfigUnion{
        OfCloud: &anthropic.BetaCloudConfigParams{
            Networking: anthropic.BetaCloudConfigParamsNetworkingUnion{
                OfLimited: &anthropic.BetaLimitedNetworkParams{
                    AllowPackageManagers: anthropic.Bool(true),
                    AllowMCPServers:      anthropic.Bool(true),
                },
            },
        },
    },
})
```

Both `OfCloud` and `OfLimited` take pointers, hence the `&`. The two flags permit package managers and MCP servers. The program checks `err` before using the result. Where programmatic provisioning isn't required, version-controlled files synced with `ant apply` are the recommended alternative.